`api/plan_matrix.py` and `api/plan_mix.py` each register a presentation in the telecom example of Anthropic's anthropics/commerce-agents repository. The first registers `present_plan_comparison` on the storefront, where every cell is filled from products the session has seen, plus the subscriber's plan and usage. The second registers `present_plan_mix` on the merchant portal, drawing on `plan_mix_rows`.